The `/mcp` command in the Claude Code CLI should list `computer-use`, the built-in MCP server that lets Claude open apps, click, type and see the screen. When the entry is absent, confirm that feature-flag fetching is on. Then go through the remaining requirements: macOS 14 or later, a plan that includes computer use, authentication through claude.ai, and an interactive session. Team and Enterprise users, for whom the feature is in public beta, also need Claude Code v2.1.336 or later and an Owner who has turned computer use on for the organization.